**`get_weather`: an example of a well-described tool schema**

`get_weather` is an example of a well-described tool schema for Claude on Amazon Bedrock. It is a `toolSpec`, the structure holding a tool's name, description and `inputSchema`. Its multi-sentence description explains what the tool does, when to use it, and that it returns temperature, conditions and humidity. Its `inputSchema` has a required `"location"` string with specific examples of valid formats, such as `"London,UK"`. In Python outline, with the contents elided:

```python
{
    "toolSpec": {
        "name": "get_weather",
        "description": "...",
        "inputSchema": ...,  # required "location" string, e.g. "London,UK"
    }
}
```